**Scrolling by notches or to a known element in browser use**

Three wheel notches is how far a page scrolls when Claude gives no amount, and anything from 1 to 10 notches may be requested. That wheel-style movement goes up, down, left or right at a chosen viewport coordinate, and the Claude API's browser use tool (`browser_toolset_20260801`) calls it `scroll`, with inputs `target: CoordinateTarget`, `scroll_direction` and optional `scroll_amount`. If Claude already has a reference to the element it wants on screen, counting notches is unnecessary: `scroll_to` takes `target: RefTarget` and brings it into view. Your application executes both in its browser and checks the inputs itself.